# Worked example: pricing a Claude Fable 5.2 workload

Claude Fable 5.2 and Claude Mythos 5.2 have the same prices, so these calculations hold for both. Rates are in USD per million tokens (MTok).

## A cached workload at standard rates

Suppose a month's traffic breaks down as follows.

| Token type | Volume | Rate | Cost |
| --- | --- | --- | --- |
| Base input | 2M | $8 / MTok | $16 |
| 5-minute cache writes | 1M | $10 / MTok | $10 |
| Cache reads | 10M | $0.20 / MTok | $2 |
| Output | 0.5M | $40 / MTok | $20 |
| **Total** | | | **$48** |

Had the million written tokens been 1-hour cache writes at $16 / MTok, that row would be $16 and the total $54.

The cache-read rate covers both hits and refreshes. On these two models it is 0.025 times base input: 0.025 × $8 = $0.20. Claude Fable 5.1 and Claude Mythos 5.1 use the same multiplier on their own base price.

## One uncached job, priced four ways

Now take 2M input tokens and 0.5M output tokens with no caching.

| Option | Input rate | Output rate | Cost |
| --- | --- | --- | --- |
| 5.2 models, standard | $8 | $40 | $16 + $20 = $36 |
| 5.2 models, batch processing | $4 | $20 | $8 + $10 = $18 |
| 5.2 models, fast mode | $16 | $80 | $32 + $40 = $72 |
| Claude Fable 5.1 or Claude Mythos 5.1, standard | $10 | $50 | $20 + $25 = $45 |

For Claude Fable 5.2 and Claude Mythos 5.2, the batch input and output rates are half the standard ones and the fast mode rates are double. For identical token counts, this job costs $9 less at standard rates than on the 5.1 models.